A missing laptop may still carry an identity provider session or open the owner's mailbox, and either one lets its holder sign back in to Claude. A Claude Enterprise administrator therefore ends or disables the person's identity provider access before anything else. Next comes an email lookup to get the member's `id`, and then the sign-out itself. Afterward the administrator looks for new sign-ins, confirms the sign-out where it is recorded, and reviews what it leaves untouched. The Admin API request at the center is `POST /v1/organizations/users/{user_id}/sign_out`, in beta.